**Q: Our setup script uses a Console API key to create telemetry destinations, and a teammate told me Anthropic changed something about that. What happened, and when?**

Anthropic's Claude changelog announced the change on December 16, 2026, under the headline "Console API keys can now only view and test telemetry destinations." A Console API key can still look at a destination and test it, but adding, changing or deleting one no longer works with that key. A script that creates destinations therefore needs a different credential, such as a service account's `org:admin` token. The other two routes for making changes are OpenTelemetry settings in the Console and an admin sign-in to the ant CLI, a command-line tool.